**After the message and the category definitions, how should a Claude moderation prompt end so my code can parse the reply?**

Anthropic's `moderate_message_with_definitions` example for the Claude API closes with a reminder, a JSON format and a formatting rule. The braces are doubled here because the text sits inside a Python f-string:

```text
It's important that you remember all unsafe categories and their definitions.

Respond with ONLY a JSON object, using the format below:
{{
  "violation": <Boolean field denoting whether the message should be moderated>,
  "categories": [Comma-separated list of violated categories],
  "explanation": [Optional. Only include if there is a violation.]
}}
Do not include markdown formatting or code fences in your response.
```

`violation` is a Boolean, `categories` lists what was violated, and `explanation` is requested only for violations. The example sends this to `claude-haiku-4-5-20251001` and passes the reply text straight to `json.loads`, so the reply has to be bare JSON.